# What the Data Engineering Plugin Contains

Data Engineering is a plugin in the Claude plugin marketplace, listed at claude.com/marketplace/plugins/data-engineering. It brings three kinds of work directly into a coding workflow: exploring a data warehouse, authoring pipelines, and managing Apache Airflow. Airflow defines each pipeline as a DAG, short for directed acyclic graph, and much of the plugin concerns writing, running and maintaining DAGs.

The plugin has three components.

**Skills.** The plugin provides over 30 specialized skills. They span five areas: DAG development, data analysis, dbt integration, data lineage tracing and Airflow deployment. Lineage is the path data takes through pipelines, from the sources that feed a table to the tables and pipelines that depend on it.

**An MCP server.** Alongside the skills, the plugin includes an MCP (Model Context Protocol) server. This server gives full access to the Airflow REST API, the programmatic interface to an Airflow instance.

**A command-line tool.** An integrated CLI named `af` lets a user interact with Airflow instances from the terminal. Its listed uses are listing DAGs, triggering runs, diagnosing failures and managing connections.

The MCP server and the `af` tool both connect the user's work to Airflow itself, one through the REST API and the other from the terminal. The skills reach beyond Airflow as well, since data analysis and lineage tracing concern the warehouse and the data that moves through pipelines.